**How a scheduled deployment decides when to fire**

A scheduled deployment in Claude Managed Agents (beta header `managed-agents-2026-04-01`) runs an agent on a recurring timetable and creates a new session at each firing. Two fields of the `schedule` object define that timetable. `expression` holds a standard POSIX cron string whose five fields are, in order, `minute hour day-of-month month day-of-week`. `timezone` holds an IANA identifier, for example `"America/Los_Angeles"`.

The cron fields are matched against the literal wall clock of the chosen zone. The expression `"0 20 * * *"` in `America/New_York` fires at 8:00 PM New York time in winter under EST and at 8:00 PM New York time in summer under EDT.

Literal matching has a cost on the two days when the clocks change. When clocks spring forward, a local time such as 2AM never occurs, so a firing set for it is skipped. When clocks fall back, some local times occur twice, and a firing set for one of them happens twice. A job that cannot tolerate a missing or doubled run belongs outside the 1-3AM local window, or in UTC.

The last layer is jitter. The deployment object lists its next fire times in `schedule.upcoming_runs_at`, and those timestamps mirror the configured schedule exactly. Actual execution is shifted to spread load across the platform. The shift is bounded at 15% of the interval between runs, and that bound has a floor of 5 seconds and a ceiling of 9 minutes. For an hourly schedule, 15% of 60 minutes is 9 minutes, so a run may begin that late. Treat the listed timestamp as the nominal time, and leave slack in any downstream deadline.